Keeping a support product running through an outage calls for failover, the ability to shift work elsewhere when one provider is down. Two architectural features in an Anthropic customer case study address that need: a secure failover architecture for enterprise reliability, and a multi-model architecture that allows seamless failover during outages. Both are features of Assembled Assist, the support product from Assembled that relies on Claude.